**Two worries about artifacts in Claude Code. Does deleting one field from an artifact's database mean rewriting the entire document? And if my connection drops while publishing, will I end up with a duplicate version?**

Claude Code 2.1.273 (September 15, 2026) addressed both. For artifact database writes, an update gained the ability to remove a single field, so rewriting the whole document was no longer needed for that job.

For publishing, the release handled the case where the connection dropped after the publish had already reached claude.ai. Such a publish was re-sent safely, where before it could fail or create a duplicate version. Keep the condition in mind: this improvement was about publishes that got as far as claude.ai before the drop.